Teams that depend on remote managed settings, policy limits or a managed `CLAUDE.md` should know that none of these takes effect during Anthropic's vulnerability scan in GitHub Actions. The same holds for what the repository itself defines for Claude Code: its settings, hooks, skills, MCP servers and any `CLAUDE.md` file all stay unloaded. This behavior is listed under what to expect from the Claude Security GitHub Action.